**`FIRST_RUN_BUDGET_USD`**

`FIRST_RUN_BUDGET_USD` is the spending cap for the baseline review in `scheduled_review.py`, the Claude Cookbook's scheduled repository reviewer built on the Python Claude Agent SDK. The baseline review is the cold run, the one that starts without a saved session. If your manual first run exits 1 with `error_max_budget_usd`, raise this value before you put the script on a schedule. A cold run that can't fit its budget never establishes a baseline, and each scheduled cycle then fails in the same way.